**Can an author change review files alone?**

An author with write access can be the person who satisfies the human requirement on a change to `REVIEW.md` or a policy file. Claude Approvals demands at least one person with write access when a rule covers such a file, and the author is allowed to be that person. If the file is left uncovered, the requirement is less certain: one person or none. Even in observe mode, where the check only shows what rules would decide, editing a policy or classifier file can need one person. Approvals names these review-controlling files protected files.